**Q: Can project tags be applied from code, and if I backfill them today will last quarter's spend pick up the codes?**

Yes to the first, no to the second. A project tag is a label on a claude.ai project, made of a tag key such as `cost_code` and a value such as `CC-4410`. You can set it in claude.ai or through the Admin API.

Tagging isn't retroactive, though. The Usage and Cost Analytics API's beta reports by project tag, available to Claude Enterprise organizations, count usage toward whatever value the project had at the moment the usage occurred. A project that had no `cost_code` value last quarter keeps that usage under `null`, and only usage after you set the tag counts toward `CC-4410`.